**Review notes: access control for a room booking integration with Claude**

The proposal under review connects Claude to a company's room booking API in two stages. Each stage has one access problem to fix.

**Stage 1: developers use the existing CLI through Claude Code.**
A CLI (command line tool) is a program run by typing a command in a terminal. Claude Code would run the same command a developer types, on that developer's computer:

```
rooms book --people 6 --at 14:00
```

The choice itself is sound. At this stage the only users work in Claude Code on their own computers and the CLI already exists, so the team builds nothing new.

*Change requested:* the proposal leaves the CLI signed in as an admin who can cancel any booking. Claude can do anything that the CLI's saved sign-in allows, so with this account Claude could cancel any booking too. Claude Code can run commands on its own, so please sign the CLI in with an account that can do only what Claude needs.

**Stage 2: a remote MCP server for staff who use chat in the Claude app.**
An MCP (Model Context Protocol) server gives Claude a tool, here `book_room`, and a remote one is hosted on the internet.

*Change requested:* the proposal launches the server with no sign-in and plans to add one later. A remote MCP server without a sign-in accepts requests from anyone who has its URL, which means that anyone holding the URL could book rooms. The sign-in needs to be in place before real users connect.